The engineering lead at a retail chain is planning three features for a store app: reading barcodes on shelf items, capturing identity cards at a pickup counter, and pulling information from printed labels. He has not yet decided which Scandit product fits each job, and he wants to know whether one Claude plugin addresses all three, from choosing a product through building the feature.

According to its listing in the Claude marketplace, the Scandit SDK plugin offers AI agent skills for integrating the Scandit Data Capture SDK. The listing names three kinds of help: product selection, documentation and implementation guides. It also names three areas: barcode scanning, ID capture and smart label capture. Those areas correspond to his three features. Product selection speaks to his open question about which product to use, while the documentation and implementation guides concern the integration work that follows.